Priya runs product for a payroll software company, and she has a year of sales notes on deals that closed and deals that slipped away. She cannot tell what they add up to.

Anthropic's product-management plugin, in the GitHub repository anthropics/knowledge-work-plugins, has a competitive-brief skill with a method for this. It is win/loss analysis, the study of why you actually win and lose deals, which the skill calls the most actionable competitive intelligence. Three of its steps apply to Priya's notes:

- Track win/loss reasons over time and check whether the patterns are changing.
- Segment by deal type: enterprise vs SMB, new vs expansion, and industry vertical.
- Identify the top 3-5 reasons for wins and for losses.

Priya would sort her deals into those segments, name the few leading reasons, and compare them across the year.